Reviewing transcripts from her team, a tech lead named Chloe notices a difference. Older sessions show Claude Code searching one file for a line, then opening that file separately, then changing it. Newer sessions go from the search straight to the change, and she wants to know whether a check is being skipped.

The check in question is read-before-edit, which the Edit tool applies to a file it is about to change. Claude Code 2.1.160 (June 2, 2026) let single-file `grep`, `egrep` and `fgrep` commands satisfy it, so Edit no longer requires a separate Read after a file has been viewed with `grep`. A command like this one qualifies:

```
grep timeout config.py
```

The change covers single-file commands, which matches the shorter transcripts Chloe is seeing.